**Worked example: gating GitHub calls with a Claude Code mod**

Suppose a developer wants a Claude Code mod to let read-only GitHub tool calls proceed while a person approves every other GitHub call. A mod does this with a hook, code that responds to an event, and the event here is `tool.check`.

**The first call is read-only.** The tool reports the call as read-only, so `e.isReadOnly` is set on the `tool.check` event. The hook reads the field and lets the call through.

**The second call is not reported as read-only.** The hook's test on `e.isReadOnly` does not pass, so the hook asks for approval instead. Its answer to the event carries this value:

```
decider: "person"
```

With that value in the answer, the ask (the request for approval) can be approved in only two ways: through the permission dialog or through a host's callback.

**The second call is made where nobody can be asked.** In that case the call does not go ahead. It is refused, and the refusal carries the reason that the mod gave.

**The hook seems not to have run.** The developer should read the transcript. When a plugin that runs first skips one of the mod's hooks, Claude Code records the skip in the transcript, naming the event and the plugin. If the `tool.check` hook was the one skipped, the notice would name that event along with the plugin responsible, which tells the developer where to look.